**An unlisted error, and the vocabulary for listed ones**

If a Safety Cases API call fails in a way that none of the listed troubleshooting symptoms match, the next place to go is the guidance on handling Compliance API errors. To match the listed symptoms correctly, know which kind of request you sent. Listing Safety Cases is one kind. Asking for a flagged message is another, and that second kind of request is called a message read.